**Just joined a company on Claude Team. In Claude Code, `/fast` gives me "Fast mode has been disabled by your organization." Did someone block it on purpose?**

Not necessarily. Team and Enterprise organizations start with fast mode disabled, and nobody can use it until an Owner explicitly enables it, at **Organization settings > Claude Code**. If that hasn't happened yet, `/fast` shows the message you got.

The identical text appears when your organization deploys managed settings that set `fastMode: false`, which is an explicit block. Outside an interactive terminal session, managed settings with `fastModePerSessionOptIn: true` also produce it. The wording doesn't reveal which case applies, so ask an Owner whether fast mode has been enabled.